**Who in an organization can configure single sign-on for Claude?**

Before assigning someone to connect a company's Identity Provider to Claude, check which role that person holds. Holding the Admin role is the requirement in Claude Console. Team and Enterprise plans ask for a different role: either Owner or Primary Owner. An IT specialist who is asked to set up single sign-on (SSO) for a Claude Enterprise plan, for example, needs to be an Owner or Primary Owner of that organization to carry it out.